An error from `terraform destroy` is the expected outcome for an environment and agent created with the default settings of the beta Anthropic Terraform provider. The cause is deletion protection, which starts enabled. To clean up, put `deletion_protection = false` in both resource blocks, apply that edit, and only then destroy:

```bash
terraform apply
terraform destroy
```